The graphing skill in the claude-tag-data-viz plugin has a firm rule for retrieved data: Claude loads retrieved labels and values from a file. It must never retype them into a shell command, because the shell can run them there. The rule opens the skill's list of gotchas, ahead of items on calendar gaps, rolling averages, log scales and negative values.